**Threat note: what a stolen Entra token is worth against the Claude API**

With Entra Workload Identity on Azure Kubernetes Service (AKS), a pod holds a Microsoft Entra token that Anthropic exchanges for an access token. Three Anthropic-side controls bear on a leak: how long, who, and how to respond.

**How long.** The federation issuer is Anthropic's record of an Entra tenant, and its `max_jwt_lifetime_seconds` caps the lifetime of tokens it accepts. Accepting longer-lived tokens means that a leaked one stays exchangeable for more time.

| Tenant situation | Value |
|---|---|
| AKS pods with default `client_credentials` tokens (60 to 90 minutes) | `7500`, as set by the Connect workload wizard's Microsoft Entra tile |
| Tokens extended past 7,500 seconds by a tenant token-lifetime policy or Continuous Access Evaluation (CAE) | raised to match the token's `exp` minus `iat` |
| AKS pods alongside managed identity workloads | `86400`, which covers both paths |

A mixed tenant needs the last row and takes on the longer exposure with it. An AKS-only tenant on default lifetimes is served by `7500`.

**Who.** The federation rule states which tokens qualify:

```json
{
  "match": {
    "audience": "<APP_ID>",
    "claims": {
      "oid": "9f8e7d6c-1a2b-3c4d-5e6f-...",
      "tid": "<TENANT_ID>"
    }
  }
}
```

For v2.0 tokens, `audience` is the client ID of the app registration representing the Claude API, identical to the token's `aud`. Every workload in the tenant can request tokens for that audience. A tight match on `oid`, the managed identity's object ID, narrows the set of identities able to exchange a token, and `tid` names the tenant.

**How to respond.** When an Entra token leaks, disable the Anthropic federation rule.